**The Simple Tool Wrapper pattern**

Simple Tool Wrapper is a pattern in the plugin-dev plugin's mcp-integration skill in which a Claude Code plugin command wraps a Model Context Protocol (MCP) tool. The command file pre-allows one tool in its frontmatter, and its steps gather details from the user, call that tool and confirm the result:

```markdown
# Command: create-item.md
---
allowed-tools: ["mcp__plugin_name_server__create_item"]
---

Steps:
1. Gather item details from user
2. Use mcp__plugin_name_server__create_item
3. Confirm creation
```